**Our CMEK key lives in AWS. Where does the Claude API show which KMS key and IAM role a config points to?**

Look inside `provider_config` on the `ExternalKey` object, the CMEK external key config returned by `GET /v1/organizations/external_keys/{external_key_id}`. In the Claude API's example for an AWS key, it has four fields: `"type": "aws"`, a `kms_arn`, a `region` and a `role_arn`.

```json
"provider_config": {
  "kms_arn": "arn:aws:kms:us-east-1:111122223333:key/abcd1234-5678-90ab-cdef-000011112222",
  "type": "aws",
  "region": "us-east-1",
  "role_arn": "arn:aws:iam::111122223333:role/anthropic-cmek"
}
```

The KMS key appears in `kms_arn` and the IAM role in `role_arn`. Keep in mind that a config's provider fields become effectively immutable once any workspace references it, because existing encrypted data needs the config for decryption.